**`NODE_EXTRA_CA_CERTS` and the Claude Code VS Code extension**

`NODE_EXTRA_CA_CERTS` names a certificate file, and Claude Code 2.1.307 (October 21, 2026) made the VS Code extension's own requests trust that file, whether it is named in the environment or in user settings. The same release changed how trusted certificates are filtered: the extension's own requests and its voice dictation both began filtering them the way the Claude Code CLI does.